**Telling a paused Skill apart from a finished one**

How does a program know that Claude still has Agent Skill work left to do? Some Skill operations run long enough to need several Claude Messages API requests, and the API can pause them partway. To let Claude go on, return the response unchanged in a subsequent request and include its container ID (`response.container.id` in Python), since dropping the ID loses the files made earlier in that turn. The marker for this paused state is the stop reason `pause_turn`, which Python code tests like this:

```python
paused = response.stop_reason == "pause_turn"
```